**The "Allow code review" switch**

"Allow code review" is the switch that starts setup for Code Review, Anthropic's hosted pull request reviewer for Team and Enterprise plans. It sits in the Code review section of the Claude Code admin settings, and an Owner of the Claude organization turns it on. The Owner then installs the Claude GitHub app, chooses the repositories it watches, and decides when reviews run. One exception applies: if this Owner is not also an owner of the GitHub organization, a GitHub organization owner must install and link the app first.